**Retention is over, but `slab/` and `media/` still hold objects. Now what?**

*Preparing to delete our EFS storage destination on Claude Platform. Retention ended, several more days passed, leftovers remain.*

At that stage you can remove them yourself. For an Amazon S3 bucket used as customer-owned storage with Enterprise Frontier Safeguards (EFS, in beta), delete the remaining objects under `slab/` and `media/` without a version ID.

The prefixes won't count as empty right away. The bucket keeps versions, and old versions and delete markers count as content too. Let the bucket's lifecycle rules clear them, which takes at least 3 days after each delete. Check the same prefixes under `safeguards-data/` as well. Once they are all empty, delete the storage destination, which is Anthropic's record of the bucket.